**Do warnings fail a marketplace validation?**

They do not. Take a plugin whose `plugin.json` has unrecognized top-level keys: the Claude Enterprise Plugins API lists it under `plugin_warnings` and the verdict is unaffected.

```json
{
  "name": "release-notes",
  "warnings": [
    {
      "message": "plugin.json has unrecognized top-level keys: owners",
      "error_code": "marketplace_sync_plugin_unrecognized_keys"
    }
  ]
}
```

Passing depends on two conditions: a well-formed `marketplace.json`, and an empty `plugin_errors` list, where each plugin a synchronization would skip appears as `{name, error, error_code}`. When both are met, the report's `valid` field is `true`.